An engineering enablement manager needs to tell developers about a code freeze next week, and her emails tend to go unread. Nearly everyone launches the same terminal coding assistant each morning, so she asks whether a message could appear there.

Claude Code, Anthropic's agentic coding tool, has a setting for this since version 2.0.32:

```
companyAnnouncements
```

The setting displays announcements on startup, which puts the freeze notice in front of a developer at the moment Claude Code opens. Timing matters for her plan, because the display is tied to starting the tool. Version matters as well: the setting was added in 2.0.32, so colleagues on an earlier release need to update Claude Code before it can show them anything.